**The `jwks` and `poll_status` objects of a federation issuer**

`jwks` and `poll_status` are nested objects on a federation issuer in the example response of the Claude API's beta List Federation Issuers endpoint (`GET /v1/organizations/federation_issuers`). There, `jwks` has `type` `"discovery"` plus `ca_cert_pem` and `discovery_base`, while `poll_status` holds `consecutive_failures`, `last_fetched_at` and `next_poll_at`.

```json
{
  "jwks": {
    "type": "discovery",
    "ca_cert_pem": "ca_cert_pem",
    "discovery_base": "discovery_base"
  },
  "poll_status": {
    "consecutive_failures": 0,
    "last_fetched_at": "2019-12-27T18:11:19.117Z",
    "next_poll_at": "2019-12-27T18:11:19.117Z"
  }
}
```